An agent can either track its workspace's default inference geo or hold a fixed one of its own. Tracking is what happens with no configuration in Claude Managed Agents (beta): every model request uses the workspace default in effect when it is served. A fixed geo, `"us"` or `"global"`, needs a pin, and only some models take one, with a 400 error returned for those that don't. The pin is the `inference_geo` setting, placed beside `id` in the agent's `model` object.